**Third-party tokens bound to the wrong user**

An account takeover results when tokens that a victim authorized end up attached to an attacker's session and identity. A benign Model Context Protocol (MCP) server acting as an OAuth client can cause this by one assumption: that the callback or redirect arriving from the third-party authorization server belongs to the user who started the request, here the attacker. The victim was the one who actually finished the authorization. This is the outcome of the phishing attack on URL mode elicitation (sending users to external URLs) that MCP version 2026-07-28 describes for servers without proper mitigation.